Storage in the Inference hooks system, which obtains allow or deny verdicts from a Claude Enterprise organization's AI security server, is limited to two categories. One is the hook configuration. The other is metadata about hook activity, for example verdicts, timestamps and request identifiers. The system holds no copy of its own of prompt or response content. That content is stored by the Claude product in use, under its own data retention rules, with hooks on or off.